Interactive Brokers (IBKR), an integration listed in the Claude marketplace, answers two kinds of requests once a user's IBKR account is connected to Claude. The first kind concerns the account itself: positions, balances, P&L (profit and loss), allocations and open orders. The second concerns the market, where the user can request real-time quotes and historical market data.